**Optional fine-tuning on the query**

"Optional but recommended" is the status that the scvi-tools skill, in the bio-research plugin of Anthropic's knowledge-work-plugins repository, gives to fine-tuning a scANVI model on query data during label transfer. The fine-tuning uses `max_epochs=100` with weight decay set to 0.0:

```python
scanvi_query.train(max_epochs=100, plan_kwargs={"weight_decay": 0.0})
```

The model being tuned, `scanvi_query`, has to be built from the trained reference model `scanvi_ref` beforehand. The new data is readied with `scvi.model.SCANVI.prepare_query_anndata(adata_query, scanvi_ref)`, after which the query model is created by `scvi.model.SCANVI.load_query_data(adata_query, scanvi_ref)`.